**A terminal helper for system administrators**

System administrators who buy a certain command-line tool type requests such as "rotate these log files nightly" or "why does this backup job fail?" Claude replies with a working script and a short account of what it does. The tool's maker wonders how to label the product, given that its audience is narrow and technical.

On Claude Platform, offerings are classified as promptable or non-promptable according to what end customers, the people using the product, can do. This tool is a coding assistant, one of the typical promptable offerings. Its end customers can describe any feature, fix, or script, and what they get back is code and explanations. The administrators' tool matches on both counts, so the maker classifies it as promptable. A coding product that works differently from this typical version is classified by what its own end customers can do.